Enterprise members can't run Claude Cowork tasks on Anthropic's infrastructure out of the box. An owner first switches on "Run Cowork in the cloud," which starts off on this plan, and afterward uses custom roles to grant a group the Cowork in the cloud capability. These steps won't help where the HIPAA configuration is applied to Claude Code (local mode) and Cowork (local mode), because cloud Cowork is unavailable there under every setting.